**How to Review an Agentic AI Use Case with Anthropic's Four Questions**

Anthropic's review process assesses each agentic use case by asking four questions, as described by Deputy CISO Jason Clinton. A reviewer can work through them in order and then decide how much access to grant.

1. **Ask what untrusted content it ingests.** Count as untrusted anything an attacker could plausibly write or alter, including outside email, the open web, third-party documents or public repositories. When the answer is "nothing," Clinton says the agent-specific risk is near zero and the review should move quickly.

2. **Ask what actions it can take, and on whose behalf.** Treat read-only access as a different concern from read/write access. Tool calls, code execution and network egress each widen the aperture. Find out whose identity the agent acts under, since every action happens under some identity.

3. **Ask what the blast radius is if it is misaligned.** The quick calculation is scope times severity. Scope is whether the bad actor or alignment incident had access to one file or the whole organization. Severity is whether the result would be an anomaly, an annoyance, a data exposure or a true incident.

4. **Ask what observability you have.** Check whether agent actions can be told apart from user actions, and whether they land in the SIEM (security information and event management system).

5. **Apply least agency.** The four answers describe the risk, and the principle of least agency says what to do with it: grant the narrowest capability that still completes the task. Anthropic's Zero Trust for AI Agents white paper discusses it further.

6. **Roll out at an admin's pace.** Anthropic's default is to enable a small group, watch the telemetry and then expand access.